**Why the hook's identity values can be believed**

Reviewing a teammate's provisioning script, Beatriz notices that it uses the requester's account ID with no signature check anywhere. She asks where the value comes from and what stops it from being forged.

The script is a `spawn-runner` hook in a Claude Code self-hosted environment (public beta on Team and Enterprise plans). The hook runs on the orchestrator before any runner exists for a queued session. The orchestrator fills variables such as `CLAUDE_RUNNER_ACCOUNT_ID` and `CLAUDE_RUNNER_ACCOUNT_EMAIL` from the work order, a signed single-use token that authorizes spawning one runner. The orchestrator doesn't verify the work order's signature itself. The claims are trusted because the work order arrives over the orchestrator's connection to Anthropic, and the environment secret authenticates that connection.

Beatriz approves the values for orchestrator-side decisions. For downstream services that need independent proof, she requires verifying `CLAUDE_CODE_SESSION_ACCESS_TOKEN`.